An agent summarizing a season of trail reports for a hiking-guide app has stopped making progress, and the session's spend sits at the cap chosen at creation. The developer assumes that the work is lost and gets ready to start over.

Restarting isn't necessary. In Claude Managed Agents (beta), dynamic workflow runs, the multi-agent jobs that an agent starts itself, pause when the session reaches its budget. Runs that the budget paused resume when the budget is raised or removed.

On the primary thread's stream, the pause appears as `workflow_run.status_idle`, an event that doesn't give a reason. After the budget changes, `workflow_run.status_running` is sent again. Raising the budget keeps a ceiling on the remaining reports, while removing it lifts the ceiling. When raising it, the developer has to remember that `max_list_cost.amount` is in cents, so `"500"` is $5.